# Questions and Answers: Threshold Compaction Status, Platforms and Data Terms

*What is threshold compaction?*
It is the automatic form of compaction on Claude Platform. You put a token threshold on ordinary Messages API requests, and the API replaces older context with a summary after input tokens reach that point.

*Why does it need a beta header?*
Beta headers are the mechanism for trying experimental features and new model capabilities that are not yet in the standard API. Threshold compaction is at that stage, and its Messages API header is `compact-2026-01-12`.

*Can it be used under zero data retention?*
Yes, it is eligible for zero data retention (ZDR), subject to restrictions on the group of models called Covered Models.

*Does that make it HIPAA eligible too?*
No. Its HIPAA status is "not eligible," and ZDR eligibility does not alter that.

*Which requests do these data terms describe?*
They describe calls to `/v1/messages` that include `context_management`.

*How does the summary get from one request to the next?*
Server-side compaction results come back in the API response and are round-tripped through it statelessly.

*Is model coverage the same on Google Cloud and Microsoft Foundry?*
It is for one pair. Claude Models on Google Cloud (Google managed) and Microsoft Foundry (hosted on Anthropic) both offer the beta through the Messages API with an identical set of seventeen models. Microsoft Foundry (hosted on Azure) has a shorter list of seven.

*Can I reach the feature through Managed Agents on those platforms?*
No Managed Agents entry exists for Google-managed Google Cloud or for either Foundry hosting option. All three list the Messages API only.